**Briefing for quality managers: what to expect in an 8D drafted with Claude for Manufacturing**

The Claude for Manufacturing plugin includes a skill called root-cause-capa, which drafts 8D reports. An 8D is the eight-discipline problem-solving document, D1 through D8, that goes to a customer after a nonconformance. Three points from the skill's 8D reference affect how a draft is laid out and whether it is accepted.

*The draft uses your template or your customer's.* An 8D is delivered against a contractual format. For that reason the skill directs Claude to work in the plant's own template or the customer's own template. That template is captured during `onboarding`, the plugin's setup skill, which starts when a user says "set us up".

*The draft keeps its original appearance.* The plugin has a shared style file, `artifact-style.md`, which the skill references as `../../../shared/artifact-style.md`. Following it, Claude is told to "never restyle a controlled document into the house look." The 8D is such a controlled document. The stated reason is short: "Styling it would make it wrong, not nicer."

*The draft should not repeat a failed action.* D7 is the discipline that prevents recurrence. According to the skill's 8D reference, proposing the same action that already failed once is "the single most predictable way for this document to be rejected." A reviewer reading D7 on a repeat problem can compare it with the earlier corrective action and check that it is more than a copy.

The plugin's README labels it a reference implementation that is not actively maintained or monitored and is provided AS IS, without warranty.